**Worked example: tuning prompt wording for latency with no eval yet**

A team runs a chat feature on the Claude API. They have fixed their model and their effort setting, and they ask the `/claude-api` skill whether rewording the prompt could shorten what users wait for. Their repository has no eval, that is, nothing runnable that scores the quality of outputs.

The first part of the answer concerns their code: where wording can cut the wait, and where it can't. After that comes the tool. With model and effort settled and wording left to tune, `/claude-api hillclimb` with the goal "Cut latency" is the fit, because it tries different wordings against the project's eval.

That description exposes the gap. Hillclimb can't work without a runnable eval to test wordings on, so this team needs one first, and `/claude-api build-eval` helps them build it. The order is:

```
/claude-api build-eval
/claude-api hillclimb      (goal "Cut latency")
```

The team can still make progress before the eval exists. They can hold their prompt up against the pattern tables of the `prompt-audit` subcommand in a read-only pass. That subcommand also has billed checks and can generate a full report and diff, but reading the prompt against the tables uses none of them.

Say that the pass turns up an instruction stated twice. Deleting one copy is a proposed change for now. The team can call it an improvement once their new eval shows that quality held and a measurement shows that the wait dropped for this chat feature.